**I've run payroll for years and would file expense reimbursement and equity vesting under compensation, not benefits. Does Anthropic's policy-lookup skill split it the same way?**

It does. In the human-resources plugin's policy-lookup skill, the Compensation topic covers pay schedule, bonus timing, equity vesting and expense reimbursement. Benefits is a separate topic, made up of health insurance, dental, vision, 401k, HSA/FSA and wellness. Time away from work has its own heading, PTO and Leave, which lists vacation, sick leave, parental leave, bereavement and sabbatical. These are three of the seven common policy areas that the skill names.